An engineer at a logistics company has one unusually long migration to do in Claude Code. His company's managed settings fix how early conversations are compacted, and he wants more room for this run alone, with everything back to normal tomorrow.

The `--autocompact` flag sets the auto-compact window for a single launch. That window is how full the context window may get before Claude Code compacts the conversation. He starts the session like this:

```bash
claude --autocompact 500k
```

A size given with the flag beats a window from any settings scope, managed settings included, and his saved setting stays untouched. The next launch without the flag behaves as before.

Two limits remain. Claude Code caps the size at the model's context window, and a usable `CLAUDE_CODE_AUTO_COMPACT_WINDOW` environment variable takes precedence over the flag.